A test run from a machine whose network differs from production's, or timed from some point after the request has left, misses the time spent uploading a conversation to the Claude API. That upload is exactly what message threads eliminate on follow-up calls by sending only new messages. To judge a thread fairly, begin timing ahead of the send and use production's uplink.